**Telling in-process workflow runs from cloud runs**

A workflow launched through the TypeScript Agent SDK either runs in-process or is handed to a cloud session. To find out which, read `status` on the `WorkflowOutput` that the `Workflow` tool returns. In-process runs report `"async_launched"`, with `"local_workflow"` as the matching `taskType`. Cloud-dispatched runs report `"remote_launched"`, paired with `"remote_agent"`. Since `taskType` is optional and `status` is always present, `status` is the field to branch on. In both cases the run's background task is identified by `taskId`.

```typescript
function isCloudRun(output: WorkflowOutput): boolean {
  return output.status === "remote_launched";
}
```